**Q: Should I attach our encryption key to the Claude Platform workspace we already use, or start a new one?**

Anthropic recommends a new workspace, and the reason is timing. On Claude Platform and Claude Platform on AWS, a customer-managed encryption key (CMEK) attached before a workspace's first request takes effect with that very request.

A workspace that is already in use behaves differently. The key can need up to a day to take effect, and whatever is written during that window stays under Anthropic's key. Data written before your key takes effect isn't re-encrypted later. To avoid the gap, create the workspace, attach the key, and only then send the first request.